**An admin deleted a whole marketplace in claude.ai, a dozen plugins included. I see zero `claude_plugin_deleted` events. Were they lost?**

Nothing was lost, because those events are never emitted in this case. The Compliance API Activity Feed records `claude_plugin_deleted` only when a plugin is deleted on its own, either in claude.ai or through the Claude Enterprise Plugins API:

```
DELETE /v1/organizations/plugins/{plugin_id}
```

When a marketplace is deleted in claude.ai together with its plugins, the feed carries a single `marketplace_deleted` event and no per-plugin events. Look for that one event instead. To learn which plugins went away, list your plugins again and compare the result with your previous inventory, since deleted plugins are absent from the next list.